**`SUMMARIZE_PROMPT` in the Claude Cookbook knowledge graph guide**

`SUMMARIZE_PROMPT` is the Python string template that the Claude Cookbook guide "Knowledge graph construction with Claude" sends to `claude-sonnet-5-5` to profile one entity. It supplies four inputs: the entity's name, its type, excerpts from documents that mention it, and the relations already recorded for it in the graph. In return it requests a factual summary of 2-3 paragraphs synthesized from those excerpts, 3-5 atomic key facts that each trace back to the documents, and a time range.

```python
SUMMARIZE_PROMPT = """Generate a knowledge-graph profile for this entity.
Entity: {name} ({etype})
Source excerpts mentioning this entity:
{excerpts}
Known relations in the graph:
{relations}
Write a 2-3 paragraph factual summary synthesized from the excerpts, resolving any contradictions by preferring the most specific claim. Include 3-5 atomic key facts, each traceable to the sources. For the time range, use YYYY or YYYY-MM format, or "unknown"/"ongoing" where appropriate. Do not invent facts not supported by the excerpts."""
```